**I'm wiring up JWT auth for the Zoom Windows Meeting SDK. What habits does the Zoom plugin for Claude recommend?**

The Windows Meeting SDK authentication guide in the Zoom plugin (in the anthropics/knowledge-work-plugins repository) lists three best practices for JWT (JSON Web Token) authentication. First, validate the token's format before using it. Second, wait for the authentication result with a timeout, printing progress updates while you wait. Third, clean up the auth service and the SDK whenever the program exits, whether authentication failed or everything succeeded. The guide gives a C++ example for each of the three: `ValidateJWT`, `WaitForAuthenticationWithProgress` and `Cleanup`.